**When a plugin's security scan warns, fails, or couldn't run**

Three outcomes of a security scan put a notice on a plugin's or skill's page in Claude **Organization settings**: a warning, a failure, or a scan that couldn't run. The notice tells an Owner of the Team or Enterprise organization what the result was and why. To have the item scanned another time, the Owner opens the menu on that page and selects **Retry scan**.